**Fast drafting, human sending for escape notifications**

Speed matters when suspect parts have reached a customer, which is why the notice about them, the escape notification, is drafted automatically. Sending is a different matter: "Nothing goes to a customer unattended, ever." A person sees the draft and sends it. Plant systems are left alone as well, with no write-back to the ERP or the quality system, and filing the nonconformance report falls to the quality owner. In Claude for Manufacturing, this customer-facing check is the later of the `ncr-writeup` skill's two approval gates.